**How do I add my new helper's value to the telemetry header in anthropic-sdk-ruby? And does header casing matter?**

Treat the Anthropic Ruby SDK's helper-telemetry header as a set of values. CLAUDE.md in the repository says to append to it and de-duplicate through the existing merge helper rather than overwrite it; overwriting is one of the ways of clobbering headers that the guide lists as a common mistake. As for casing, header names compare case-insensitively inside the SDK. On the wire, though, `Net::HTTP`, the library under the gem's transport, re-canonicalizes their casing.